# Slash commands in the early Claude Code releases

A slash command is an instruction that begins with `/` and is typed inside a Claude Code session. Several versions, all dated April 2, 2025, extended both the set of commands and the way users found them.

Finding a command became easier first. Version 0.2.21 brought fuzzy matching for commands, meaning approximate matching of typed text against command names, and version 0.2.26 listed fuzzy matching for slash commands again among its changes.

New built-in commands followed. Version 0.2.26 added `/approved-tools`, a command for managing tool permissions, alongside a word-level diff display that improved code readability. Version 0.2.34 introduced Vim bindings for text input, which a user enabled with `/vim` or through `/config`. With version 0.2.37 came `/release-notes`, which let users view release notes at any time.

Between those releases, version 0.2.31 opened the mechanism to users. Markdown files placed in `.claude/commands/` directories appeared as custom slash commands, and their purpose was to insert prompts into the conversation. A built-in command such as `/approved-tools` shipped with Claude Code, whereas a custom command came from a Markdown file that someone wrote.

| Version | Change to slash commands |
|---|---|
| 0.2.21 | Fuzzy matching for commands |
| 0.2.26 | `/approved-tools`; fuzzy matching for slash commands |
| 0.2.31 | Custom commands from `.claude/commands/` |
| 0.2.34 | `/vim`, or `/config`, to enable Vim bindings |
| 0.2.37 | `/release-notes` |